**Q: What does "environment" mean in Claude Managed Agents? I figured it's where the prompt and model settings go.**

Those settings live elsewhere: the model, system prompt, tools, MCP servers and skills belong to the agent. An environment in Claude Managed Agents (beta) is the configuration for where sessions run, a session being a running agent instance working on a task.

There are two kinds of location to choose from. One is an Anthropic-managed cloud sandbox. The other is a self-hosted sandbox on your own infrastructure. In the usual workflow, you create the environment after the agent, and then start a session that references both of them.